A design agency's operations lead, Tomás, plans to change how his colleagues log in to Claude on Monday morning. He wants them to use the agency's shared company login, and he wants accounts to be handed out through the same system. On Friday he wonders whether there is anything he ought to know before he switches it on.

The Claude Help Center has an article written for that moment: "Important considerations before enabling single sign-on (SSO) and JIT/SCIM provisioning". As the title says, it is meant to be read ahead of enabling these features, and it addresses both halves of his plan, the single sign-on part and the provisioning part with JIT or SCIM. Tomás finds it in the collection "Identity management (SSO, JIT, SCIM)", where it is the first article listed, ahead of "Set up single sign-on (SSO)" and "Set up JIT or SCIM provisioning".